**Troubleshooting: pulling dashboard metrics with Claude in Chrome**

These entries cover Claude in Chrome, the browser extension for paid plan users, when it collects metrics from analytics tools such as Amplitude and Mixpanel.

**Claude asks for permission on every dashboard page.**
Go to Settings → Permissions and turn on "Always allow actions on this site" for Amplitude, Mixpanel and other work tools you trust. This gives Claude persistent access to those sites, which speeds up navigation across many pages significantly. It is intended for trusted tools.

**You need numbers from several tools and want Claude to see all of them at once.**
Drag each dashboard tab into Claude's tab group. Look for the green banner, which confirms that Claude can access all the tabs. Claude then reads across the tools simultaneously, with no manual switching on your part.

**You are not signed in to one of the analytics tools.**
Log in through Chrome before starting the request. Claude navigates to dashboards and reports using your own sessions, so being logged in is the required preparation.

**A number in the summary looks wrong or surprising.**
Hold the report and send a follow-up prompt in the same conversation asking Claude to dig into that metric. If onboarding conversion shows 71% and it was 78% last week, for instance, ask Claude to go into Mixpanel and show where in the onboarding flow people are dropping off. You get more detail on the figure before you share it.